An executive assistant schedules, moves and cancels Zoom calls all day for two directors. He has heard that Claude can look through past meetings, but his question is different: does the Zoom connection only look backward, or does it have anything for managing the meetings themselves?

The tool list of Zoom for Claude, a connector in the Claude marketplace, includes four meeting management tools:

```
meeting_create
meeting_update
meeting_delete
in_meeting_control
```

The first three are named for creating, updating and deleting a meeting, the same three jobs that fill his day. The fourth, `in_meeting_control`, is named for control within a meeting. These tools appear in the same connector as search tools like `search_meetings`, and the listing's tagline mentions acting on meetings as well: "Search, recap, and act on your Zoom meetings".